**Q: Need a per-model cheat sheet for fast mode in self-hosted Claude Managed Agents. We're on the Claude API.**

With the `anthropic` provider, or with a model gateway in the `anthropic-messages` format, setting `speed` to `"fast"` on an agent behaves like this:

| Model | Result |
| --- | --- |
| Claude Fable 5.2 | Accepted by default |
| Claude Opus 5.5 | Accepted by default |
| Claude Opus 5 | Accepted by default |
| Claude Opus 4.6 | Accepted, but runs at standard speed |
| Claude Opus 4.8 | Refused by your server, as the Claude API does |

These defaults don't carry over to other providers. Fast mode is off by default on `bedrock` and on gateways in other formats, unavailable on `vertex`, and a separate model on `foundry`.